Suppose a Claude Managed Agents agent needs current weather and the lookup happens in your application. The agent has to know what the tool is called, what it does and which input it takes, here a required `city` string, and the platform needs a policy for its calls. One object in `tools` carries all of that, and `"type": "custom"` marks it as a custom tool:

```json
{"type": "custom", "name": "get_weather", "description": "Fetch current weather for a city.", "input_schema": {"type": "object", "properties": {"city": {"type": "string", "description": "City name"}}, "required": ["city"]}, "permission_policy": {"type": "auto"}}
```

Because `auto` relies on the name and description, a tool that changes something should say so in `description`.